Picking an inactive Claude Code conversation back up can consume a noticeable part of the 5-hour usage limit. One alternative is a fresh conversation, where Claude is able to look up the earlier one when you mention it; resuming regardless also remains possible. Claude Code 2.1.304 (October 19, 2026) put this choice in front of users on Pro and Max plans by adding a warning at resume time.